**JSON parse errors from a cut-off function call**

A smart-home assistant lets Claude call the app's functions to set lights and thermostats. Its loop runs every call as soon as a response arrives, and now and then it throws a parse error on arguments that end mid-string.

The app has Resumable Messages enabled (beta, header `resumption-2026-10-08`), and on the Claude API such a turn can pause inside a client tool call, meaning a call that the app's own code executes. An incomplete call must not be parsed or run.

Complete calls also wait. While the turn is paused, the app sends each complete `tool_use` block back together with the other complete blocks, with no `tool_result` for it. The thermostat and light functions run only later, once a response has `stop_reason` set to `tool_use`.